# Planning memo: cloud or self-hosted environments for Claude Managed Agents on Claude Platform on AWS

A team that reaches Claude through its AWS account can build on Claude Managed Agents without leaving Claude Platform on AWS, the offering that Anthropic operates while AWS supplies authentication, access control and billing. Agents, environments, sessions, scheduled deployments, credential vaults, memory stores, webhooks, multiagent orchestration and self-hosted sandboxes are all included. The AWS offering departs from first-party Claude Managed Agents in three areas: reauthentication of autonomous sessions, memory stores in self-hosted sandboxes, and the way self-hosted workers authenticate. The last two bear on the choice of environment.

**Does the agent need a memory store?**

| Where the session runs | Claude Platform on AWS | First-party Claude Managed Agents |
| --- | --- | --- |
| Cloud environment | Can attach memory stores | Can attach memory stores |
| Self-hosted environment | Cannot attach memory stores | Can attach memory stores |

The restriction is enforced at the start. On Claude Platform on AWS, a session for a self-hosted environment that includes a memory store is rejected when it is created. An agent that depends on memory stores therefore belongs on a cloud environment.

**Which credential will the workers hold?** A worker on a self-hosted environment has two options on Claude Platform on AWS: AWS IAM with SigV4 signing, or an API key generated in the AWS Console. An environment key is not one of them. Environment keys generated in the Claude Console do not work against the Claude Platform on AWS endpoint, so a worker configuration built around one needs a new credential.

**Recommendation.** Run sessions that use memory stores on cloud environments. Reserve self-hosted environments for sessions that attach none, and provision IAM credentials or an AWS Console API key for their workers before rollout.